Dele manages his agency's Claude organization and has set aside an hour on Friday to get Claude reviewing pull requests. The company's GitHub organization, however, is owned by the CTO, and Dele is only a member there.

This matters for Code Review, because the feature reaches repositories through the Claude GitHub App. Installing that app and linking it to the Claude organization requires an Owner of the GitHub organization. Being an Owner or Claude Ship admin on the Claude side is a separate kind of access, needed for turning Code Review on and changing its settings.

Dele should ask the CTO to install the Claude GitHub App and link it to the Claude organization before he starts. With the app already linked, turning on the switch under **Review** in **Organization settings > Claude Ship** and clicking **Turn on** enables Code Review, and Dele then adds repositories.